Where should the safety net go? A developer making a trivia-night question generator has to decide how much of her streaming code to protect so that the host sees a friendly message instead of a crash.

The Claude API Python SDK pattern puts `try:` around the entire `with client.messages.stream(...)` block, including the `text_stream` loop that prints text as it arrives. Three handlers follow: `anthropic.APIConnectionError` for a lost connection, `anthropic.RateLimitError` for rate limiting, and lastly `anthropic.APIStatusError`, whose `status_code` identifies the API error.

```python
try:
    with client.messages.stream(
        model="claude-opus-5-6",
        max_tokens=64000,
        messages=[{"role": "user", "content": "Write ten geography questions"}]
    ) as stream:
        for text in stream.text_stream:
            print(text, end="", flush=True)
except anthropic.APIConnectionError:
    print("\nConnection lost. Please retry.")
except anthropic.RateLimitError:
    print("\nRate limited. Please wait and retry.")
except anthropic.APIStatusError as e:
    print(f"\nAPI error: {e.status_code}")
```

The example uses Claude Opus 5.6.